A single API, with the status Available and support for all models, is what some platforms list for caching Claude prompt prefixes. That API is the Messages API, and no Managed Agents entry accompanies it. The platforms with this one-row prompt caching listing are Claude Models on Google Cloud (Google managed), Amazon Bedrock (bedrock-runtime), Microsoft Foundry, and Amazon Bedrock.